**My approval step waits for a person to type an answer, and one of my tools does slow synchronous work. Is that fine with the async Managed Agents tool runner?**

Not as direct calls. When you use the Python SDK's async session tool runner for Claude Managed Agents (`client.beta.sessions.events.tool_runner`) beside your own event loop, neither your approval function nor an async tool should block. Send blocking work through `asyncio.to_thread`:

```python
import asyncio

from anthropic import beta_async_tool

@beta_async_tool
async def run_tests(test_path: str) -> str:
    return await asyncio.to_thread(run_suite, test_path)
```

`run_suite` stands for your own synchronous function. Apply the same treatment to approvals: if `approve(event)` is your blocking function that decides allow or deny, call it as `await asyncio.to_thread(approve, event)`.